One agent can treat its agent toolset and its MCP tools differently in Claude Managed Agents (beta). Say agent toolset calls should wait for approval while a trusted MCP server's tools run without a check. List both toolsets in `tools`, as in this Python fragment:

```python
mcp_servers=[{"type": "url", "name": "github", "url": "https://mcp.example.com/github"}],
tools=[
    {"type": "agent_toolset_20260401", "default_config": {"permission_policy": {"type": "always_ask"}}},
    {"type": "mcp_toolset", "mcp_server_name": "github", "default_config": {"permission_policy": {"type": "always_allow"}}},
],
```

This split works because the `agent_toolset_20260401` entry and the `mcp_toolset` entry each accept a separate `default_config.permission_policy`.